He corrected the setup for a Google Cloud Storage bucket, applied it again, and now asks a colleague whether to retry at once. The bucket is for a fitness chain's class-scheduling assistant built on Claude.

The answer is to wait 10 minutes. With customer-owned storage in Enterprise Frontier Safeguards (in beta), the Admin API activate request returns a 400 error with `error.details.error_code` set to `storage_verification_failed` when a check fails. For Google Cloud Storage, the procedure is to do what each `message` in `error.details.failed_checks` says, allow 10 minutes if the setup was applied again, and then resend the request.

Resending isn't always the right move. External Storage is the Admin API's name for the registered bucket, and a `message` can say to create new External Storage. In that case he activates the new one instead of the one that failed.